**Q: I already clicked Grant admin consent, so every permission should be covered. Why do members still get a Microsoft consent prompt, and sometimes AADSTS65001, when connecting Microsoft 365 in Claude Desktop?**

**Grant admin consent** covers only the permissions listed under the app registration's **API permissions**. If the Microsoft 365 connector requests a Microsoft Graph permission that isn't on that list, your consent never included it. The same error also appears when the Graph permissions were never approved for the tenant at all. Compare the registration with the **Microsoft 365** card on the Claude for Government Config page: everything selected under **Access** must be listed under **API permissions**, along with `User.Read` and `offline_access`. Add whichever ones are missing, then select **Grant admin consent**.